**404 and 400 from the local session messages endpoint**

404 Not Found from `GET /v1/compliance/apps/sessions/local/{session_id}/messages` in the Claude Enterprise Compliance API has four possible causes: every call in the session aged past retention, the key cannot read the session's organization, the session does not exist, or zero data retention is in effect. A malformed session ID gets 400 Bad Request. When only the earliest calls have aged out, the request succeeds. The transcript then opens with one `content_unavailable` placeholder whose `reason` is `retention_elapsed`, and the retained messages come after it.